"Find information about the product launch" is a weaker request than one that says which tools to look in, such as Slack and Google Drive. A time frame like "last week" also helps. Several sources can be drawn together at once: "Compile information from SharePoint documents, Slack discussions, and meeting notes about our hiring process." When a question is complex, have Claude go source by source before pulling the findings together. These are the best practices for enterprise search, Claude's "Ask Your Org" project on Team and Enterprise plans.